Zain Lakhani, Pendo's Chief AI Officer, called the pace of progress among the company's strongest Claude Code adopters "stunning." He said it makes Pendo's people feel powerful, and he explained why: "You don't need a full dev team to build something useful." Speaking in Anthropic's customer Q&A about Pendo's internal use of Claude, Lakhani condensed the idea into two short lines: "Build like an engineer. Think like a team of ten."